**Decision guide: three choices when building an application on Claude**

The answers below follow the evaluation set in the Claude Cookbook's Retrieval Augmented Generation guide, published July 2, 2024, whose recorded run used Claude 3 generation models. That guide builds retrieval on an in-memory vector database and embeddings from Voyage AI.

**Dot product or cosine similarity?**
Either one works for Voyage embedding vectors. Voyage embeddings are normalized to length 1, which makes the two calculations equivalent. This Python function with NumPy is therefore sufficient for two Voyage vectors:

```python
import numpy as np

def similarity(a, b):
    return np.dot(a, b)
```

The equivalence rests on that normalization, so it should not be assumed for vectors of other lengths.

**Webhooks or pulling?**
These are the two main ways to integrate with an external system.

| Approach | Advantage | Drawback |
|---|---|---|
| Push-based (webhooks) | More scalable | Exposes a public endpoint, which has security implications |
| Pull-based | Easier to implement | Less efficient because of unnecessary system calls |

Choose the push-based approach when scalability is the priority and the security implications of a public endpoint have been considered. Choose the pull-based approach when ease of implementation outweighs efficiency.

**Instructions alone, or instructions with examples?**
Add examples to the prompt when any of three problems appears. If Claude misreads the instructions, examples reduce that misinterpretation. If responses vary in layout or tone, examples enforce consistent structure and style. If responses miss the intended result, examples guide Claude toward the desired output. This advice was recorded for the Claude models available in July 2024.